One configuration profile can go to all of an agency's Claude Desktop devices when connecting them to Claude for Government, without a separate address per user or per machine. This is safe because the address inside the profile doesn't vary across the agency and contains neither credentials nor details about users, and because Claude for Government refuses a request to it unless a signed-in session is present. The shared value is the bootstrap address, stored in the `bootstrapUrl` setting.